T+5 is the last day of the typical 5-day close calendar in the close-management skill of Anthropic's finance plugin, and it is the fifth business day after month-end. Its key activities are final adjustments, the hard close (finalizing the financial statements), the period lock, distribution of the reporting package, the forecast update and the retrospective. The controller, FP&A (financial planning and analysis) and finance leadership are responsible for the day.